A team porting a Messages API integration to AWS should check how it hands images and documents to Claude. If the code points to them by URL, or relies on the Files API for input, that part will not carry over. Neither input source is available on `bedrock-mantle`, the endpoint behind Claude in Amazon Bedrock.